An elevator-inspection reporting product still has `claude-opus-4-6` and `claude-sonnet-4-6` in its configuration. Before adding packaged report-writing procedures to its agents, the maintainer wants to learn whether a model upgrade has to come first.

It doesn't. Such packages are skills in Claude Managed Agents (beta, header `managed-agents-2026-04-01`), and both models are supported. Seven Opus models work with skills: `claude-opus-5-6`, `claude-opus-5-5`, `claude-opus-5`, `claude-opus-4-8`, `claude-opus-4-7`, `claude-opus-4-6`, and `claude-opus-4-5-20251101`. Four Sonnet models do: `claude-sonnet-5-6`, `claude-sonnet-5-5`, `claude-sonnet-5`, and `claude-sonnet-4-6`. Certain Fable, Mythos, and Haiku models are supported too.

In Python, the existing ID stays in `model` and the skill is added beside it:

```python
import anthropic

client = anthropic.Anthropic()

agent = client.beta.agents.create(
    name="Inspection Reporter",
    model="claude-sonnet-4-6",
    system="You draft elevator inspection reports.",
    skills=[{"type": "anthropic", "skill_id": "docx"}],
)
```